**My helper always opens a browser for SSO and has no silent mode. How do I stop Claude Desktop on 3P from launching it halfway through a session?**

Set `inferenceCredentialHelperSilentRefreshEnabled` to `false`. The setting is meant for a credential helper (the executable that prints an inference token) that can't run safely outside the `interactive` context, the `CLAUDE_HELPER_CONTEXT` value meaning that the user started a session and is present.

```json
{
  "inferenceCredentialHelper": "/opt/corp/bin/corp-cred-helper",
  "inferenceCredentialHelperSilentRefreshEnabled": false
}
```

Claude Desktop on 3P then holds on to the cached credential until the next session start. Instead of re-running the helper mid-session, it shows the user an expiry prompt.